**Turning a Claude Tag gateway into a bundle connection**

A Claude Tag gateway, your service in front of internal systems, becomes a connection inside an access bundle with its host set as the allowed website. At registration time the admin either selects an existing bundle under **Access bundle** or builds a new one through **New bundle** (when shown), **Bundle name** and **Create bundle**. The step is optional, since **Not now** completes the dialog with no bundle attached. The button that actually creates the connection is **Add to bundle**.